**Unsure whether a tag change went through?**

A `POST` to the beta project tags endpoints of the Claude Admin API can fail after its change has been applied, leaving you uncertain about the project's state. Resending is safe here, since the outcome matches what the first attempt would have left. That guidance is for status `503`. Status `429` also calls for a resend, but only after pausing for as many seconds as the `retry-after` header specifies.